**Q: My understanding is that the On-Call Kit's Slack hookup needs a Team or Enterprise plan, and that I can't finish it entirely on my own. Is that right?**

Right on both counts, unless you are an Owner yourself. Anthropic's On-Call Kit reaches Slack through Claude Tag, which makes @Claude a member of your Slack channels and is available on Claude Team and Enterprise plans. Invite it in the incident channel:

```
/invite @Claude
```

An Owner then has to attach the read-only connections for your tools. The kit's `TAG-SETUP.md` separates what you can do yourself from what needs your Claude org Owner, and it includes a paste-ready request message with a suggested pilot spend limit.